Dreaming, in Claude Managed Agents, verifies and enriches memory between sessions, according to the description of the Code with Claude session "Memory and dreaming for self-learning agents". That account gives dreaming two jobs, verification and enrichment, and places both in the interval between one session and the next. The same description names dreaming, alongside memory, as what turns Claude Managed Agents into self-learning systems.